Someone holding a long list of funders who must pick a few proposals to write can ask Claude, in chat on Claude.ai, to make the tradeoffs visible. The reply itself contains the visual. A filter trims the plotted points and the table rows at the same time, and buttons turn what is shown into a ranked shortlist. The chart that Claude can draw for this job is a risk-reward scatter, with the funders placed by their risk and their payoff.